On Claude Platform on AWS, the `external_key_id` parameter of Update Workspace takes the key's ARN when the customer-managed encryption key is an AWS KMS key. The organization's own key must be a single-Region key located in the same Region as the Workspace. If that key lives outside the Workspace's AWS account, updating an active Workspace is the only way to attach it. The field is write-once and requires CMEK to be enabled for the organization.